"A field guide to Claude Fable 5," published on claude.com on July 6, 2026, argues that reducing and planning for unknowns is in many ways the skill of agentic coding. Unknowns are the gaps between what a user gives Claude and the real constraints of the work. In the author's view, the best agentic coders have relatively few of them: they know what they want in detail and are deeply in sync with both the codebase and model behaviors. Even so, they assume unknowns exist. The author says working with Claude can improve this skill.